**Choosing layouts from a PowerPoint template**

Before editing a template, the pptx skill in `anthropics/skills` has Claude look at all of its slides in one labeled grid and choose layouts from it. The grid is meant for that analysis and not for visual QA. Up to 12 slides fit in `template-thumbs.jpg`; longer decks are split into `template-thumbs-N.jpg` files. Leaving out the output prefix is risky, since the default `thumbnails` wipes out another deck's grids in the same directory with no warning. A `.potx` has to be copied under a `.pptx` name beforehand. The command is `python scripts/thumbnail.py template.pptx template-thumbs`.